**Q: Starting a Claude Managed Agents session: always two requests?**

Only when you leave out `initial_events`. Without it, you create the session and then post a `user.message` event in a second call. Pass a non-empty `initial_events` list to `sessions.create` and the two steps collapse into one: the agent loop starts in that same call, and the session comes back already moving toward the `running` status. The feature rides the standard `managed-agents-2026-04-01` beta header, and the Python SDK needs `anthropic>=0.118.0`. If your organization's beta header doesn't carry `initial_events` yet, the field is dropped rather than rejected, so check that the session leaves `idle`.